`IChatClient` integration is one of the things the Anthropic C# SDK offers. The SDK gives .NET applications written in C# convenient access to the Claude API, and it is distributed through NuGet as the `Anthropic` package, which is the official SDK from version 10 onward. Its platform requirement is .NET Standard 2.0, and later versions also meet that requirement.